A junior analyst has been handed an exchange API key by a colleague and wants to finish connecting it to Tres Finance before lunch. The tres-wallets-upload skill in the TRES Finance plugin for Claude Code puts two mandatory questions in his way. Before accepting the credentials in step EX-3, Claude is told to ask them as yes/no questions:

1. "Do you confirm the API key has **read-only permissions**? (yes/no)"
2. "Do you agree to the **Tres Finance Terms of Service**? (yes/no)"

The skill instructs Claude to proceed only once both are confirmed, so one yes is not enough. If the analyst does not know what permissions the key has, he needs to find out before answering the first question. When the credentials and both confirmations are collected, the account is stored in the queue format and the flow moves on to step EX-4.